**Does Claude's voice mode run on some lighter model? I figured it was only good for quick questions.**

Voice mode, where you talk with Claude aloud, can use the same Claude models as text chat, so it keeps up with harder questions as well as quick ones. Your plan determines which models you can use. When you turn voice mode on, it begins with the model you last used in text chat, for example Sonnet, Opus, or Haiku, and automatically moves to the latest generation of that model. You can switch mid-conversation with the model selector, where you choose a model without picking a specific generation. One exception: Claude Fable is not currently available in voice mode.